Seats at a robotics firm's advanced prompting workshop go only to engineers who have finished a prerequisite Claude course. The sign-up form treats an earned badge as proof, and one engineer who finished weeks ago keeps getting turned away.

A badge is the wrong signal. Some Claude Academy courses have no badge, and a badge can be deleted or revoked. The Admin API's enrollment, a member's record in one course, states completion directly: `status.type` equals `completed`. In the Python SDK, the form's check becomes:

```python
enrollments = client.organization.academy.enrollments.list(
    order_by="updated_at", order="asc", limit=1000
)

for enrollment in enrollments:
    if enrollment.actor.type == "user_actor" and enrollment.status.type == "completed":
        print(enrollment.actor.user_id, enrollment.course_id)
```

A finished status can look like `{"type": "completed", "completed_at": "2026-10-08T18:04:00Z"}`, with the completion time beside the type. The endpoint is for Claude Enterprise organizations, apart from those with HIPAA readiness enabled.